**Advisor tool: the workloads it suits**

The advisor tool, a beta Claude API feature in which a lower-cost executor model consults a higher-intelligence advisor model, is a fit for long-horizon agentic workloads. Examples are coding agents, computer use and multistep research pipelines. In these jobs most turns are mechanical, yet an excellent plan is crucial. Pairing the two models yields quality close to what the advisor model would reach working alone, while the bulk of token generation happens at the executor model's rates.